**Nine packages under `com.anthropic.models.beta` that lose one-value enums**

`agents`, `deploymentruns`, `deployments`, `dreams`, `environments`, `memorystores`, `sessions`, `userprofiles` and `vaults` are the packages under `com.anthropic.models.beta` where nearly all the one-value enums removed in Claude Java SDK v3 lived. A one-value enum is a single-member enum behind a required field, almost always `type`. In v3 that field is a `JsonValue` filled in by the builder, as it already was on `TextBlockParam`. Optional fields keep their enum, including the `type` of `BetaManagedAgentsBashToolConfigParams`.